Priya, a backend developer, writes long prompts in Claude Code and wants Ctrl+E to open her external editor. She isn't sure how to spell a key combination in a config file.

Claude Code reads custom shortcuts from `~/.claude/keybindings.json`, which the `/keybindings` command creates or opens. In that file, a modifier is joined to its key with the `+` separator: `ctrl+k` is Ctrl+K, `shift+tab` is Shift+Tab, and `meta+p` is Option+P on macOS and Alt+P elsewhere. Several modifiers can be stacked in one keystroke, as in `ctrl+shift+c`.

Priya adds a block for the `Chat` context, which covers the main chat input area:

```json
{
  "bindings": [
    {
      "context": "Chat",
      "bindings": {
        "ctrl+e": "chat:externalEditor"
      }
    }
  ]
}
```

Claude Code detects the change and applies it without a restart.